An application security engineer at an online ticketing company wants to find out whether the code that decides who may see which orders has holes in it. The Descope plugin for Claude includes a skill for this, `auth-review`, which performs a static security review for authentication and authorization vulnerabilities. He can call it directly by typing:

```
/auth-review
```

The skill is also meant for plain requests, such as asking to audit auth, find identity breaches, review access control or hunt for IDOR flaws. Since his worry is about access to other customers' orders, he could ask Claude to review access control and hunt for IDOR, both of which fall within what the skill is described as covering.